A sales manager has a job interview in two weeks and a board presentation soon after, and she assumes that study tools are meant only for students sitting exams. Kuliko AI's listing in the Claude marketplace describes a wider audience. Kuliko says the plugin helps people prepare for exams, interviews, presentations and certifications, along with "the moments that matter most". Both of her events are named in that list. The listing also covers different amounts of material: it addresses learners who are reviewing a single chapter as well as those mastering an entire course. Kuliko AI works by connecting a Kuliko study library to Claude and turning the learner's notes, PDFs, slides and documents into flashcards, quizzes, summaries and mind maps.